**Matching an old `cowork` key to its newer name**

An administrator who finds a key starting with `cowork` in a Claude Desktop third-party (3P) configuration may be looking at one of six earlier names. Since release 19.28495.0, `coworkEgressAllowedHosts` is also called `allowedEgressHosts`, and `coworkSessionRetentionDays` is `taskSessionRetentionDays`. The four remaining keys moved to a `workspaceVm` prefix: `coworkVmDiskSizeGB` became `workspaceVmDiskSizeGB`, `coworkVmIpv6Enabled` became `workspaceVmIpv6Enabled`, `coworkEDRIntegration` became `workspaceVmEdrPackagePath`, and `coworkEDRIntegrationVendor` became `workspaceVmEdrVendorId`. Older app versions understand only the `cowork` spellings.